**Q: I work on a banking team. Which agent in anthropics/financial-services builds pitch books, and what do I send it?**

That is the `pitch-agent` template, a Claude Managed Agent tied to the repository's investment-banking vertical plugin. It takes comps (comparable companies), precedents and an LBO (leveraged buyout) analysis and turns them into a branded pitch deck. Its steering event, the message sent to the agent's session to direct the work, names a target, an acquirer and a thesis:

```
Build pitch book: <target> / <acquirer>, thesis: <text>
```

Three leaf workers sit under it: researcher, modeler and deck-writer. The deck-writer is the only one that has the `Write` tool.